**No "thinking" row in the Claude price table**

*I looked through the per-model token prices on Claude Platform and can't find a row for thinking. Am I missing it?*

You aren't missing anything, because thinking has no price of its own. Thinking is the reasoning Claude does before it answers, and it uses the two rates the model already has. Tokens spent thinking during a response are billed as output tokens. Thinking blocks from earlier turns that stay in the context are billed as input tokens.

Take Claude Opus 5.5, at $4 per million input tokens and $20 per million output tokens (USD). There, 1,000 tokens of fresh thinking cost $0.02, and the same 1,000 tokens cost $0.004 at the input rate on a later turn.